Cortex Agents and large-scale data processing are the means by which enterprises can unlock their data's potential, according to a Snowflake product manager. The claim rests on pairing Claude's reasoning, planning and problem-solving with Snowflake's platform, described as trusted by over 10,000 organizations worldwide. No Claude version is named in the remark, which Anthropic's Snowflake case study attributes to Harshal Pimpalkhute, Principal Product Manager for Cortex AI.